# Questions and Answers on the Zoom Plugin's Team Chat Runbook

**Where is the runbook, and when should it be used?**
The Team Chat 5-Minute Preflight Runbook is the file `skills/team-chat/RUNBOOK.md` in the partner-built Zoom plugin of the GitHub repository anthropics/knowledge-work-plugins. Developers are meant to work through it ahead of deep debugging, since it is designed to surface the most frequent Zoom Team Chat failures fast.

**Does a skill have to include such a runbook?**
No. The runbook calls itself a recommended operational convention and says that it is not a required skill file. It identifies `SKILL.md` as the agent-skill standard entrypoint and adds that `SKILL.md` is also a navigation convention for larger skill docs.

**Is a root `.env` file enough for credentials?**
The runbook says not to assume so. If credentials are split by mode, the developer should confirm that the running server loads the actual files, which are `project/team-chat-api/.env` and `project/chatbot-api/.env`.

**Which paths should the demo app serve?**
Its current pages are `/team-chat/user-demo` and `/team-chat/bot-demo`. Requests to `/team-chat/api/*` should resolve as well, which the runbook checks under app routes and the reverse proxy.

**What if the browser requests `/api/channel/*` and receives 404?**
Those are the old routes. The runbook accepts either of two fixes: the frontend can be updated, or compatibility routes can be kept.